**TypeScript: I'm benchmarking my agent with and without message threads. How do I get a thread-free baseline from the beta tool runner?**

Disable it when you create the runner, because the Claude SDK's beta tool runner uses a message thread unless told otherwise. A message thread (also in beta) keeps the conversation on the server so that later requests carry only new messages.

```typescript
toolRunner({ ..., thread: false })
```

The Python form is `tool_runner(..., thread=False)`. For the threaded side of your benchmark, note that a runner that creates its own thread defaults to `continue_unthreaded`. It therefore proceeds without `thread` after a `thread_unsupported_request` error, or when the first continue request after a replay returns `thread_not_found` again, so some turns might not be threaded.